Claude Academy's Claude Cowork example of adapting a textbook page, run on Claude Opus 5.5, begins with three attachments: a photo of a plate tectonics spread, a text file of state standards, and a CSV roster of student reading levels. The teacher requests one slide deck of 8–10 slides, three one-page reading handouts and a 3-question exit ticket, a short worksheet that checks the standard. Level A is below grade, B is at grade and C is above. The handouts keep the same concepts while vocabulary and sentence length vary, and every student gets the same exit-ticket questions.